`output_config` can be sent per message on Claude Opus 5.5 and Claude Fable 5.1. Used that way in the Claude API, it changes the effort level, which governs how many tokens Claude spends, while a conversation is already under way. The prompt cache is preserved across the change, so a session that began at `medium` can continue at `high` and keep its cache.